**Two missing-result errors compared**

`tool_use ids were found without tool_result blocks immediately after` and `was found without a corresponding ... block` are both Claude API errors about absent results, yet they constrain the user message differently.

| Error | Rule for the user message |
| --- | --- |
| `tool_use ids were found without tool_result blocks immediately after` | One `tool_result` per `tool_use` block, placed before any text |
| `was found without a corresponding ... block`, previous `stop_reason` `tool_use` | One `tool_result` per client `tool_use` block, with nothing after them |

The second error arises when a server tool is still waiting to run.